# Troubleshooting: Date Parsing Fails on a Get Compliance Role Response

**Symptom.** A Python script reads the JSON returned by the Claude API's Get Compliance Role endpoint (`GET /v1/compliance/organizations/{org_uuid}/roles/{role_id}`) into a dictionary called `role`. It works for some roles and raises an error for others at this line:

```python
created_day = role["created_at"][:10]
```

**Cause.** The script assumes that every field is a string. The role object has five fields, and they fall into two groups.

Three of them are plain strings. The `id` field holds the role identifier as a tagged ID, a prefixed value such as `rbac_role_01SGBg3kEnZrdsVR2QmyJbvD`. The `name` field holds the role name, and `description` holds the role description.

The other two are typed as string or null. The `created_at` field records when the role was created, and `updated_at` records when it was last updated. When present, each is an RFC 3339 date-time, for example `2025-03-12T18:22:41.123456Z`. Either one can be null, which Python's JSON parser turns into `None`, and slicing `None` fails.

**Fix.** Test each timestamp separately before using it:

```python
def day(timestamp):
    return timestamp[:10] if timestamp is not None else "unknown"

print(role["id"], role["name"], role["description"])
print("created:", day(role["created_at"]))
print("updated:", day(role["updated_at"]))
```

**Related check.** If you convert the timestamps to date objects, confirm that your parser accepts fractional seconds and the trailing `Z`, because the example value `2025-03-12T18:22:41.123456Z` contains both.